When an agent should do its own work but get strategic input partway through a turn, say to plan, to get past a blocker, or to have its work reviewed before it finishes, Claude Managed Agents (beta) lets the session's primary thread consult another model. You must opt in, because the capability starts disabled, and Amazon Bedrock doesn't offer it. Opting in takes an object with only `type` and `model`, shaped `{"type": "enabled", "model": "..."}`. That object is the value of `advisor` inside the agent's `multiagent` block.